The wildcard entry `owner/*` in a Claude Tag Bundle names every repository that the GitHub App reaches in the GitHub organization `owner`. Its coverage isn't frozen when it is saved: repositories that the App reaches there later are covered too. Only the write access list, `repositories`, takes this form, and the read-only list doesn't. The Claude Tag API is in beta and available to Claude Enterprise organizations only.